**Q: I assumed Claude Academy's API course is all about code and skips how to write the prompts. Do I need to look elsewhere for that?**

No, prompt writing has a module of its own. In the Claude Academy course "Building with the Claude API", the module called "Prompt engineering techniques" starts with a lesson named Prompt engineering and then gives one lesson to each of four techniques: Being clear and direct, Being specific, Structure with XML tags, and Providing examples. It ends with "Quiz on prompt engineering techniques". You'll find it third in the course, after the Prompt evaluation module and before Tool use with Claude.